A late start and a compressed timeline would have prevented the 2025 "State of Electronic Music" project from being completed had Claude not been used, according to the founder of the company that produces it. "We have the capacity to engage with policymakers, speak at industry events, and work directly with stakeholders to implement recommendations," he added about the team's advocacy work. The founder is David Boyle of Audience Strategies.